**A film-location scout mixes several kinds of helper**

For a location-scouting assistant, the developer combines a slow in-house sunlight simulation, a connected booking service, Claude-run code that calls tools, and a second model for advice. The simulation is an async tool on the Claude Messages API. Can the rest share the request?

Server tools, the MCP connector (used here for the booking service) and programmatic tool calling are supported with limits: their calls can't be async, so only the simulation runs that way. The advisor tool, which supplies the second model, is supported on one condition. If the request has the wait tool, a running result or a late result (results sent during or after an async call), the advisor's `model` must support async tools. Otherwise the request returns a 400 error, so the developer confirms that support before choosing the advisor.